**`bedrock-2023-05-31` on a Rust client for older Claude models**

`bedrock-2023-05-31` is the earlier API version that the Anthropic Rust SDK must send when it calls a Claude model numbered 4.6 or lower on Amazon Bedrock's `bedrock-runtime` endpoint. It is set once, as a default header, while the client is built:

```rust
let client = bedrock::ClientBuilder::from_env()
    .region("us-west-2")
    .default_header("anthropic-version", "bedrock-2023-05-31")
    .build()?;
```

Routing does not affect the requirement. It applies to `global.anthropic.claude-opus-4-6-v1` and to `us.anthropic.claude-opus-4-6-v1` alike, because these models don't support API version `2026-10-21` on Bedrock.